**Q: Which of the usual tool options do I lose by adopting the computer use or browser use toolset in the Claude Messages API?**

On the client toolsets `computer_toolset_20260801` and `browser_toolset_20260801`, expect these limits:

- `allowed_callers`, which restricts who can call a tool, accepts only `["direct"]`. A code execution caller such as `"code_execution_20260120"` can't be listed, so programmatic tool calling from the sandbox isn't possible.
- `strict`, which makes names and inputs follow tool definitions, isn't available.
- `input_examples`, the sample input objects, isn't available.

The API answers `strict: true`, `input_examples` or a code execution caller on a toolset entry with an `invalid_request_error`. You keep `cache_control` on the entry and `defer_loading` per member in `configs`.